The team behind a podcast transcription service wants a worker to write show notes over a whole weekend. They plan to ask for a temporary token lasting 48 hours. In a test, a token also stopped working sooner than the duration they had requested.

Both points come down to how Claude Platform on AWS limits short-term API keys, the time-limited tokens generated from AWS credentials. The lifetime defaults to 12 hours. It is capped at the lesser of three values: the requested duration, the expiry of the AWS credentials used, and 12 hours.

A 48-hour request therefore yields 12 hours at most. If the generating credentials expire in one hour, the token lasts one hour at most, whatever was requested. For the weekend run, the team generates new tokens along the way and constructs a new client with each one, because the SDK does not refresh short-term keys automatically.